Sending 800k input tokens to Claude Opus 5.6 costs $3.20 at its $4 per million token base input price, or $1.60 through the Batch API at $2 per million. The per-token rate is the same one that a 9k-token request pays, and prompt caching discounts keep their standard rates too. This flat treatment of the full 1M token context window is long context pricing for Claude 4.6 and later models, apart from Claude Haiku 5.5, and for Claude Mythos Preview.